**Is it running when no note appears?**

Lena, a QA engineer, turned on the Claude Code plugin that is supposed to flag overlooked tradeoffs and doubtful results. After a long test-repair session she has seen no note, and she can't tell whether anything is reviewing the conversation.

The plugin is the "You should know" mod, built into Claude Code v2.1.287 or later and off by default. Its checks are background requests, and a note appears above the prompt input only when a check finds something. To watch the checks happen, Lena sets `CLAUDE_CODE_YOU_SHOULD_KNOW_DEBUG=1` in her shell before she starts Claude Code:

```bash
export CLAUDE_CODE_YOU_SHOULD_KNOW_DEBUG=1
```

The variable has to be in place before launch, so she exits the current session, sets it, and starts Claude Code again. The checks she observes count toward her plan's usage limits or API costs.